**Troubleshooting: a `role: "system"` entry is rejected by the Claude Messages API**

*Symptom.* An agent loop on a model that supports mid-conversation system messages (system instructions placed inside `messages`) has its request rejected after inserting one. Work through these checks for any message holding `text`, `tool_addition`, or `tool_removal` blocks.

**Check the previous turn.** A 400 error results when the message follows an ordinary assistant reply. Only two predecessors are valid: a `user` turn, which may contain `tool_result` blocks, and an `assistant` turn whose end is a server tool result.

**Check the next turn.** A `user` message directly afterward also produces a 400. The system message has to be last in the array or be followed by an `assistant` turn.

**Look for a split tool call.** Inserting the message between a `tool_use` block and the matching `tool_result` returns a 400. Move it after the user turn that holds the result.

**See whether the assistant turn was paused.** A paused turn is one that ends in a server tool result. At that spot the API takes `text` blocks but refuses `tool_addition` and `tool_removal`, the blocks used by the beta tool changes feature. Resume the turn first and put the tool change in the next `system` message.

**Inspect `clear_at`.** A turn-scoped message, marked `clear_at: "next_user_message"` and requiring the `mid-conversation-system-clear-at-2026-08-21` beta header, accepts text only. Tool change blocks, `output_config`, and `cache_control` are all disallowed on it. A typical error reads:

```text
messages.3: a turn-scoped system message supports text blocks only (clear_at: 'next_user_message')
```

After such a message clears, keep resending it byte-for-byte on later requests.